Price Target & Recommendation is a 300-500 word part of the equity research report that Task 5 (Report Assembly) produces in the initiating-coverage skill, found in Anthropic's financial-services repository under the equity-research vertical plugin. Four things go into it: the final recommendation, the price target stated with its upside percentage, the key catalysts along with their timeframes, and the key risks to that target.